Some Claude Managed Agents sessions should use the newest definition that a team has published with the Anthropic Terraform provider, and others should remain on a known one. Each apply that changes an `anthropic_beta_agent` (a type backed by a beta API) publishes another version, and how a session refers to the agent settles the choice. For the newest definition, the session supplies nothing but the agent's ID. To remain fixed, it adds a version alongside that ID.